A company whose Macs are a mix of Intel models and Apple Silicon models does not have to sort them by processor before installing the Claude app. One build runs on both kinds of machine, with support extending to all Mac hardware. That download is the Universal build of Claude Desktop for macOS.